A furniture retailer's support assistant sends the same long policy text with every Claude API call, and shoppers attach photo after photo of damaged parts. Replies take longer to begin as chats grow, and traffic arrives in bursts after each promotional email.

The developer needs a faster time to first token, and four input-side levers on the Claude API address it:

- Send fewer input tokens on each call.
- Cache the static prefix, here the policy text, with prompt caching so it isn't reprocessed every time.
- Pre-warm the cache, which suits bursty traffic like the rush after an email.
- Use message threads on long or image-heavy conversations to avoid resending the conversation.

She should rerun her eval after each change to confirm that answers still meet her quality bar, especially after trimming input.